A ticketing platform's developer wants the signed login token for a partner service to last a whole day, so she asks for 86,400 seconds. The Claude Tag API answers `400` with no error code.

This API is in beta for Claude Enterprise organizations only. With an `oauth2_jwt_bearer` credential in a Bundle, Claude Tag signs a JSON Web Token (JWT) and exchanges it for an access token. The field `jwt_lifetime_seconds` sets how long the JWT is valid. It must be 1–3,600 and defaults to 300. An `auth` object with the longest lifetime looks like this in Python:

```python
from pathlib import Path

auth = {
    "type": "oauth2_jwt_bearer",
    "private_key": Path("private-key.pem").read_text(),
    "token_endpoint": "https://login.example.com/oauth2/token",
    "issuer": "crm-client",
    "audience": "https://login.example.com",
    "jwt_lifetime_seconds": 3600,
}
```

The text fields have a ceiling too: `token_endpoint`, `issuer`, `audience`, `subject` and `scope` are limited to 4,096 bytes each.